Readability is a suggested criterion for Claude's legal summaries that calls for clear, easy-to-understand text. When the audience is not made up of legal experts, it also means leaving out legal jargon that could confuse them. Bias and fairness, another suggested criterion, asks that the summary depict the legal arguments and positions in an unbiased and fair way.